Copy, paste, rename: that is how a developer on a wine shop's pairing assistant extended working reference-handling code to cover hits from the store's search. The line for plain text worked, so he followed the pattern and typed `TryPickCitationSearchResultLocation`. The build can't find that method.

One letter is missing. In the Claude API C# SDK, each citation attached to a text block is a `TextCitation` union, and its accessor methods aren't all spelled alike. The three for documents use the singular `Citation`:

- `TryPickCitationCharLocation`
- `TryPickCitationPageLocation`
- `TryPickCitationContentBlockLocation`

The two for search use the plural `Citations`:

- `TryPickCitationsSearchResultLocation`
- `TryPickCitationsWebSearchResultLocation`

His store's hits are `search_result` blocks, so the method he needs is `TryPickCitationsSearchResultLocation`. The plural also appears in the type name when he switches on `.Value` instead:

```csharp
switch (citation.Value)
{
    case CitationsSearchResultLocation s:
        Console.WriteLine($"{s.CitedText} ({s.Source})");
        break;
}
```